A curriculum director's district has adopted a carefully sequenced math program. She worries that teachers asking an AI tool for lessons will get material that pulls against how that program is built.

The rubrics in Anthropic's k12-teacher-skills repository, developed with Learning Commons, address this through a commitment called curriculum coherence. It runs through the Pedagogy (`P`) criteria, which judge whether an output reflects sound instructional design. The commitment says the repository's skills should help teachers work within their adopted curriculum. It also sets a condition: when a teacher uses a high-quality instructional material, abbreviated HQIM, outputs should be coherent with that curriculum's design logic.

If her program is such a material, she can review a generated lesson by asking whether it follows the logic of the adopted curriculum, and treat a mismatch as a Pedagogy concern.